Not every Claude Code feature is offered in Claude for Government. Someone who works in Claude Desktop on Claude for Government and plans to carry over their Claude Code habits should leave one of them out, because Claude for Government does not include it. The missing feature is fast mode.